**`managed-agents-2026-04-01` on work item requests**

The value `managed-agents-2026-04-01` goes in the `anthropic-beta` header, and `2026-10-21` goes in the `anthropic-version` header, in the example calls that fetch a single work item from a self-hosted environment. The call they accompany is the Claude API's Get Work Item endpoint, a beta endpoint reached at `GET /v1/environments/{environment_id}/work/{work_id}`.